A bookkeeper named Hiroshi wants one workspace per client, where each client's tasks, files, and rules for Claude stay together. A colleague has shown him how she does it, but Hiroshi installed the Claude app on his computer long ago and can't remember when he last updated it.

What his colleague uses is projects in Claude Cowork, which are dedicated workspaces that group related tasks with their own files, context, instructions, and memory. Projects in Cowork require the latest version of Claude Desktop, so the update comes first. Hiroshi goes to claude.com/download, the address for both downloading Claude Desktop and updating it. With the latest version installed, he meets the version requirement. His plan matters too: Claude Cowork on desktop is available on all paid plans, meaning Pro, Max, Ultra, Team, and Enterprise.